# Header map: which Claude Code variable sets which request header

Several Claude Code environment variables end up as HTTP headers on API requests. Working backward from the header is a quick way to find the right variable.

| Header | Variable |
| :- | :- |
| `X-Api-Key` | `ANTHROPIC_API_KEY` |
| `Authorization` | `ANTHROPIC_AUTH_TOKEN` |
| `x-api-key` (Claude Platform on AWS) | `ANTHROPIC_AWS_API_KEY` |
| `anthropic-workspace-id` | `ANTHROPIC_AWS_WORKSPACE_ID` |
| `anthropic-beta` | `ANTHROPIC_BETAS` |
| Headers that you name | `ANTHROPIC_CUSTOM_HEADERS` |

**Credentials.** `ANTHROPIC_API_KEY` displaces a logged-in Pro, Max, Ultra, Team, or Enterprise subscription: always with `-p`, and after a one-time approval in interactive mode. Running `unset ANTHROPIC_API_KEY` restores the subscription. The `ANTHROPIC_AUTH_TOKEN` value is prefixed with `Bearer `.

**Claude Platform on AWS.** The workspace ID is mandatory and accompanies every request. The workspace API key, generated in the AWS Console, takes precedence over AWS SigV4.

**Betas.** Claude Code sends the beta headers it needs on its own. The comma-separated `ANTHROPIC_BETAS` list adds more, for an Anthropic API beta that lacks native support so far. It works with a claude.ai subscription, whereas the `--betas` flag demands API key authentication.

**Custom headers.** Write `Name: Value` pairs separated by newlines. From v2.1.227, a character that HTTP headers can't carry, such as a zero-width space or curly quote, fails the request with an error giving the pair's position. A value that sets a credential, org or tenant, routing, or API-behavior header (`Authorization` or `Host`, for example) needs approval when delivered by server-managed settings. In project or local settings, it follows the rules for when `env` values apply.